A sales analyst named Devon found a forecasting skill posted by a stranger online and uploaded it to his company's Claude Enterprise organization. It appeared without any message or label, and he told his team it had been "certified safe."

That reads too much into the result. What checked the upload was Claude's skill and plugin security scanning, an Enterprise plan feature, and a skill that appears with no message after its scan has a **Pass**. The scan looks for signs that a skill or plugin misuses the access it is given, for example by sending files to a service the user didn't choose. A pass says only that the scan found no such signs. It makes no claim that the skill is safe in every other way. Devon should still ask who wrote the skill, because skills and plugins should be added only from sources he trusts.